**What's the point of that odd `next_page` string from the Claude Code Analytics API? A plain number seems simpler.**

The string is a cursor, an opaque token such as `page_MjAyNS0wNS0xNFQwMDowMDowMFo=` that encodes the position of the last record you received. Because the next request continues from that record, pagination stays stable even while new usage data arrives. Each pagination session also keeps a consistent data boundary, so that you neither miss records nor receive duplicates while walking through the pages. The design is aimed at organizations with large numbers of users, whose day of Claude Code activity spans many pages of `/v1/organizations/usage_report/claude_code`. Pass the token back unchanged in the `page` parameter, and keep going until `has_more` is `false`.